**Canonical path resolution in a memory tool handler**

Canonical path resolution is one of the safeguards to consider when implementing Claude's memory tool, whose file operations run in your application. The handler first turns the path Claude requested into its canonical form and then verifies that this result still lies within the memory directory. Languages ship path security utilities for the job, and using them is the suggested route; in Python, the examples are `pathlib.Path.resolve()` and `relative_to()`. Validation of this kind belongs on every path in every memory command.